**Delete Code Artifact**

Delete Code Artifact is the endpoint in the Code section of Anthropic's Compliance API that permanently deletes a Code Artifact and all its versions. Anthropic describes it as "a destructive operation that cannot be undone." The call uses the DELETE method, with the Artifact's `artifact_id` in the path.

```
DELETE /v1/compliance/apps/code/artifacts/{artifact_id}
```